# Worked example: reading a Claude for M365 session in your own collector

An administrator has connected Claude for M365 to the company's observability stack through a custom OpenTelemetry collector endpoint. The collector was not delivered by an administrator-managed settings document. A user in Claude for Outlook asks Claude to search the web, call a connector, and draft an email. Here is what the administrator can expect in the exported spans (a span is the record of one operation in a trace).

**The audit trail.** Spans bound for a custom collector skip the allowlist filter that applies to Anthropic's own collector. They carry session identifiers, the surface, tool inputs and outputs, prompt content and document references. Because prompts and document content land at this endpoint, the administrator scopes its access controls and retention accordingly.

**The search and the draft.** On a tool span, the `tool.input` attribute holds what Claude passed to the tool. The words of the web search can show up there, as can the drafted email or, in another session, a script. The value is recorded up to the attribute size cap. A few kinds of tool call produce no tool span at all, so the list of tool spans is not guaranteed to cover every call.

**The connector call.** The name of a connector tool is recorded as `mcp_tool`, both on spans and on the `office_agent.*` log records.

**Claude's reply.** The text that Claude wrote back in chat is not in the export. Chat replies are included only when an administrator-managed settings document selects them.